**`"thinking": {"type": "adaptive"}` and the models that should receive it**

`{"type": "adaptive"}` is the value of the `thinking` field that selects adaptive thinking, a mode of extended thinking in the Claude Messages API. Anthropic recommends it for three groups of models: Claude Fable and Mythos 5, 5.1 and 5.2; Claude Opus from version 4.6 onward; and Claude Sonnet from version 4.6 onward. The field belongs at the top level of the JSON request body, beside `model` and `messages`.

```json
{
  "model": "claude-opus-5-6",
  "max_tokens": 16000,
  "thinking": {"type": "adaptive"},
  "messages": [{"role": "user", "content": "What is 27 * 453?"}]
}
```